Step 13 of the earnings-analysis skill's workflow, in the anthropics/financial-services repository on GitHub, is titled "Create DOCX Report." It instructs Claude to use the DOCX skill to produce the earnings update as a Word document of 8-12 pages. The step itself gives only a short list of key actions. The complete page-by-page templates and formatting requirements are kept in a separate file, `report-structure.md`, which the workflow links to.